**We ran an eval a while back and settled on a Claude model. We've since rewritten the prompt. The model decision still stands, doesn't it?**

Not necessarily. An eval's result is tied to the prompt and the cases it used, where each case is one input paired with the answer you expect. Change the prompt or the cases, and the right model can change too. Run the eval again whenever you change either one.

For the rerun, give every model the same cases and the new prompt, so that the model is the only thing that differs between runs. Drop any model that misses your accuracy floor, the share of cases it must get right before you'd ship it, and pick the remaining one with the lowest cost per completed task.